**Q: After an update, our `.mcpb` extensions stopped loading in our third-party Claude Desktop deployment. I thought they load by default and only installing is blocked?**

That was the old behavior. Claude Desktop v1.19367.0 (2026-07-07) made a breaking change for third-party (3P) deployments: Desktop Extensions, in both the `.dxt` and `.mcpb` formats, no longer load unless `isDesktopExtensionEnabled` is set to `true` in managed configuration. Before that release they loaded by default and only the install UI was blocked, just as you remember. To get your extensions loading again, an administrator needs to set `isDesktopExtensionEnabled` to `true` in the deployment's managed configuration.